**Would leaving the system prompt out entirely give me a Claude Sonnet 5.6 request with nothing added by the API?**

No. The Claude API adds a short note to the system prompt telling Claude Sonnet 5.6 its approximate writing speed, and the model receives that note whether or not you send a system prompt of your own. There's also no request parameter that turns it off.

The model uses the speed to make rough time estimates. One visible side effect is that Claude Sonnet 5.6 might mention its speed in a response or repeat the note. If you see that in your output, it comes from this note and not from anything in your request.